`requestedAccessTokenVersion` deserves a check whenever an existing Microsoft Entra app registration is repurposed as the token audience for Claude API Workload Identity Federation. Left unset, it results in v1.0 tokens. Configured as `api.requestedAccessTokenVersion: 2`, it results in v2.0 tokens. To learn which version your Azure workload actually receives, decode a sample token and read its `ver` claim; v1.0 tokens show `1.0`.